A solo developer is building a market research helper on the Messages API. She wants Claude to look up current information online and then run calculations on the numbers it finds. Her plan so far is to write her own search wrapper and to rent a server where generated scripts can run, and both jobs look like weeks of upkeep.

Anthropic already provides tools for both needs. Web search covers looking things up online, and code execution covers running code. Both tools run on Anthropic's side rather than on the developer's own machines. Instead of building and hosting the two home-made pieces, she can add code execution and web search to her agent as Anthropic-provided tools and spend her time on the parts specific to her product.